Subtitles for a film festival are translated by a Go pipeline running `claude-sonnet-5-6`. Its author would like `claude-opus-5-6` available for consultation on the same request, but a request has only one top-level `Model` field, so she can't see where a second name goes.

It goes on the advisor tool, a beta, server-side tool of the Claude API. In the Go SDK's `anthropic.BetaMessageNewParams`, the top-level `Model` names the executor, and the tool's own `Model` field names the advisor:

```go
params := anthropic.BetaMessageNewParams{
    Model:     "claude-sonnet-5-6", // executor
    MaxTokens: 4096,
    Tools: []anthropic.BetaToolUnionParam{
        {OfAdvisorTool20260301: &anthropic.BetaAdvisorTool20260301Param{
            Model: "claude-opus-5-6", // advisor
        }},
    },
    Messages: []anthropic.BetaMessageParam{ /* ... */ },
    Betas:    []anthropic.AnthropicBeta{anthropic.AnthropicBetaAdvisorTool2026_03_01},
}
response, err := client.Beta.Messages.New(ctx, params)
```

Her pipeline needs no `tool_result` round-trip for it. If she changes either name later, the advisor must remain greater than or equal to the executor, since invalid pairs return 400.